**How to turn on Claude Code self-hosted environments**

A self-hosted environment is a named destination that runs Claude Code cloud sessions on hosts in your own network, using programs called runners. The feature is in public beta on Team and Enterprise plans and starts out disabled.

1. **Confirm eligibility.** An organization with Zero Data Retention enabled can't use self-hosted environments, and neither can one with the HIPAA configuration applied.
2. **Ask who relies on ultrareview.** While the **Allow self-hosted environments** setting is on, Claude Code refuses to start ultrareview, so tell those users before changing the setting.
3. **Check that cloud sessions are enabled** for the organization. The self-hosting setting requires them.
4. **Have an Owner enable the feature.** The Owner opens the **Cloud environments** admin page at `claude.ai/admin-settings/cloud-environments` and turns on **Allow self-hosted environments**.
5. **Create the environment** in claude.ai admin settings. It groups the runners that will execute its sessions.
6. **Decide how runners get started.** One option is to start them yourself and keep them running. The other is the autoscaling orchestrator, a second process that you host, which starts runners as sessions queue.
7. **Look for the environment in the picker.** Start a cloud session and check the environment picker in the session-start UI, where your organization's environments are listed alongside the Anthropic-hosted ones.

Whichever runner option you choose in step 6, the environment needs to be set up only once. It appears in the picker on every supported surface.